**Progress update frequency for MCP tools in Claude Code**

Progress updates, the short messages an MCP tool sends about how far along it is, should arrive often enough that Claude Code's timer never gets close to the idle timeout. That timeout is the longest a tool may stay silent before Claude Code ends the call. Its defaults are five minutes over HTTP and 30 minutes over stdio, so spacing updates well under five minutes apart covers both connection types.